Switching an asynchronous job between Claude Opus 4.5, 4.6, 4.7, 4.8 and Opus 5 leaves its per-token rate unchanged at $2.50 input and $12.50 output per million tokens. Moving to Claude Fable 5 or Fable 5.1, or to the limited-availability Mythos 5 or Mythos 5.1, doubles it to $5 and $25. Moving to Claude Sonnet 4.6 lowers it to $1.50 and $7.50. Those rates already include the 50 percent discount of the Batch API.